**Why a stale production report is worse than none**

People believe production reports and act on them, which makes a report built on old data more harmful than having no report at all. For this reason a failed overnight export should be announced first in the output, outranked only by a safety implication, and the previous day's file should never be substituted without saying so. These instructions come from `absent-is-not-zero.md`, the file shared across Anthropic's Claude for Manufacturing plugin.